After running its weather lookup, a marathon coaching app starts a fresh conversation with Claude that contains only the forecast. The runner's question and Claude's request for the data are both missing from it.

The follow-up request in Claude's client tool round trip extends the existing conversation. With the Python SDK, `messages` still holds the original question, `response` is the first reply, `tool_use` is the block in it that requested the call, and `tools` is the list sent the first time:

```python
messages += [
    {"role": "assistant", "content": response.content},
    {"role": "user", "content": [
        {"type": "tool_result", "tool_use_id": tool_use.id, "content": weather}
    ]},
]
followup = client.messages.create(
    model="claude-opus-5-6",
    max_tokens=1024,
    tools=tools,
    tool_choice={"type": "auto", "disable_parallel_tool_use": True},
    messages=messages,
)
print(next(block for block in followup.content if block.type == "text").text)
```

Claude's own reply goes in as the assistant turn, the result follows as a user turn, and both `tools` and `tool_choice` are passed again unchanged.